An identifier that lacks the usual prefix can show up when listing the Plugins held by a Claude Tag Bundle, because entries added in claude.ai may take a different form. Apart from those, each identifier starts with `plugin_`. A check that rejects any other string could drop a claude.ai entry by mistake. This rule and its exception describe the `plugin_ids` array in the response of Get Bundle Plugins, a beta endpoint of the Claude API.